**Recording how open runs ended: archive versus delete**

To keep a record of how a session's open workflow runs (executions of agent-written, multi-agent programs) finished in Claude Managed Agents (beta), note how removal affects reporting. Deleting the session successfully leaves no `workflow_run` event for the end of its runs. Archiving it successfully stops each open run with the result `{"type": "stopped"}`, and the closing events can be read afterward, though only from the session's event list and never from the stream. The events to look for are `workflow_run.status_ended` and, for a phase left open, `workflow_run.phase_ended`.